**Q: Which model for auto permission mode in anthropics/claude-code workflows?**

Use `claude-opus-4-6` or a newer model. That is the instruction in the repository's `CLAUDE.md` for workflow steps that run the Claude Code action with `--permission-mode auto` in `claude_args`. The reason it gives is that on a model older than `claude-opus-4-6`, Claude Code falls back to its default permission mode. A step on an older model would therefore carry the flag without running in auto mode, the mode in which a tool call that needs permission and isn't covered by the allowed tools runs only if Claude Code's safety review passes it.